**Getting the complete body of a stored memory**

To see everything an agent wrote into one entry of a Claude Managed Agents memory store (beta storage that persists across sessions), request that entry individually by its ID. The response carries the whole text rather than an excerpt. Over HTTP the request is `GET /v1/memory_stores/{memory_store_id}/memories/{memory_id}`. With the Python SDK, given a store object `store` and a memory object `mem`, the call is `memories.retrieve()`:

```python
retrieved = client.beta.memory_stores.memories.retrieve(mem.id, memory_store_id=store.id)
text = retrieved.content
```